BusyCal, a plugin in the Claude marketplace, has two tools devoted to availability: `query_availability` and `find_next_available`. They correspond to two abilities that the plugin's listing describes, checking a user's availability and finding free time. Like the plugin's other tools for events and tasks, both operate through BusyCal on the user's Mac.